`--google-cloud-project`, `--google-cloud-workspace-id` and `--google-cloud-location` are the `ant` CLI's flags for Claude Models on Google Cloud (Anthropic managed). When no project is given, `ant` uses the one that the Google credentials carry, and the location defaults to `global`. For authentication, `ant` accepts whatever Google's Application Default Credentials find. A service account key file named by the `GOOGLE_APPLICATION_CREDENTIALS` variable is one such credential.